If a company finds that its Claude Team plan access is no longer active and wants it back, the way to restore it is to resubscribe. An organization owner is the person who can take this step. The owner does so by opening Organization settings and then going to Billing.